# Troubleshooting installed Claude plugins

These entries apply to plugins (bundles of skills, MCP connectors, commands and agents) managed in claude.ai and the Claude desktop app.

## The plugin's page has no on/off toggle

Use the plugin's menu to turn it off. The menu route doesn't work for a plugin you added yourself from a marketplace or the directory when the page lacks a toggle. In that case, remove the plugin and add it again when you need it. A plugin that is merely turned off comes back when you open it and turn it on. On Team and Enterprise plans, a plugin your organization requires can't be turned off or removed.

## Edit with Claude is missing from the menu

**Edit with Claude** opens a conversation with a prompt about changing the plugin, but not every plugin's menu has it. It doesn't appear for plugins that come from your organization's own marketplaces.

## The plugin changed and no one asked for approval

This is expected. Plugins from a marketplace or the directory update from their source, and a new version lands on your account automatically after it syncs, with nothing for you to accept.

## A Claude Science plugin can't use a new website

An update to a Claude Science plugin can add a website. You receive the update regardless, but the added site may not work until it's allowed.

## Adoption looks too low

On Team and Enterprise plans, **Adoption** on the plugin's page is the number of people in your organization who used the plugin in the last 30 days. Two things can hold it down: the count refreshes daily, so very recent use may not show yet, and usage from older versions of Claude Code and the desktop app may be left out.